A paralegal who maintains the legal team's tooling notices that one entry in the product-legal plugin's list of fast-changing law has drifted. She also wonders what a launch review ought to say when it mentions a deadline that could shift again.

Both answers are in `references/currency-watch.md`, the currency watch file in the product-legal plugin of Anthropic's claude-for-legal repository. When she updates any entry, she must also change the last-verified date at the top of the file, since skills check that date to decide whether the list is stale. For reviews, the file directs that whenever a launch review cites a rule, an effective date or an enforcement posture, it should carry this note: "This area moves — verify at [source]. See `references/currency-watch.md`." The bracketed part names where the reader should check.